**I'm nervous about automating this. If I run the example /nda-first-review skill in Claude, what do I get back, and could it send the NDA out for signature?**

You get a review written as a doc, and the skill's steps tell Claude not to send, sign, or forward anything. This example skill, a saved workflow from the Claude for legal tutorial, structures the doc in a set way. It starts with a recommendation, lists what needs a lawyer's decision, and ends with sources and assumptions. The sources let you trace each point, and the assumptions show where context may be missing. Read and evaluate the review before you use or share it.